**Q: We want a script that shows which monitoring groups our Zoom Phone account has and then sets up a new one. Which calls should we be looking at?**

A: You need two methods on the same path, `/phone/monitoring_groups`, under the base URL `https://api.zoom.us/v2`.

```
GET  /phone/monitoring_groups
POST /phone/monitoring_groups
```

A GET request gets the list of monitoring groups on an account, and its operation ID is `listMonitoringGroup`, written in the singular. A POST request creates a monitoring group under the operation ID `createMonitoringGroup`. Neither path contains a group ID. Both belong to the Monitoring Groups tag of the Zoom Phone API, as listed in the endpoint inventory that ships with the Zoom plugin in Anthropic's knowledge-work-plugins repository.